**Q: Before I sink an afternoon into debugging our Zoom Contact Center integration, are there a few fast sanity tests I can run?**

The Contact Center runbook in the partner-built Zoom plugin (Anthropic's knowledge-work-plugins repository) lists four quick probes for this purpose:

1. The app context and status APIs return valid values.
2. Engagement events fire when the agent switches engagements.
3. Chat, video and scheduled callback can each be started and ended once without leaving stale state.
4. For web integrations, nothing is blocked by CSP (Content Security Policy) or by a domain allow-list.

These probes are part of a five-minute preflight that is meant to be run before deep debugging begins.